**Q: I put a docs link in my agent's system prompt, but the agent won't fetch it. Web tools are enabled on our self-hosted Claude Managed Agents server. What's going on?**

Where the URL came from is what matters. Agents fetch a URL only if it arrived through one of four sources: a user message, a custom tool result, a search result, or a page that was already fetched. A system prompt isn't one of them. The same goes for a URL that shows up only in a file or in an MCP tool result. In all three cases the fix is identical: send the URL in a user message, and it becomes eligible for `web_fetch`.